Priya manages a territory with a mix of huge customers, small shops and companies she has never spoken to. She wants preparation notes for next week's calls, but a ten-minute check-in shouldn't get the same pages of research as a major deal review.

The weekly-prep-brief skill in the partner-built Common Room plugin, found in Anthropic's knowledge-work-plugins repository, handles this through its briefing guide. The plugin connects Claude to Common Room's MCP server, and the guide tells Claude to calibrate research depth based on account type. It uses three levels: Full, Standard and Minimal. Strategic accounts, active opportunities, renewals within 90 days and brand new prospects get Full depth. A routine call with a mid-market customer gets Standard. A quick check-in with a small account gets Minimal. Priya's meetings are therefore each researched at the level that matches the kind of account involved.